Prompt files, prompt strings and the code that sends them are one place where Claude searches a codebase for agents under Anthropic's single-agent-loop-kit skill. Agent classes, graph nodes, handoff or delegate tools and "agents as tools" are another, and agents reached by the main agent through MCP are a third. Whatever turns up is counted if it has a system prompt of its own, has a model loop or context of its own, and is called by another agent or a router. The kit's audit step calls such a thing a subagent.